A real estate broker opens a script-generated listing presentation and finds that the photo meant for the right side is missing from the slide. The script had placed it 11 inches from the left edge, assuming a page about 13 inches wide.

Anthropic's `pptx` skill, in the anthropics/skills repository, explains this trap in the `pptxgenjs` library. The default canvas is `LAYOUT_16x9`, which measures 10" × 5.625", not 13.3" wide. The larger canvas is `LAYOUT_WIDE`, at 13.3" × 7.5". Coordinates past the edge are written to the file as given rather than clamped, so the shape simply isn't on the slide. The skill's rule is to set `pres.layout` before adding any slides. For a design planned at 13.3" wide, such as the broker's, that means choosing `LAYOUT_WIDE` first.